**Storing Claude's replies for the next request**

Code that tidies a response before saving it to history, for instance by discarding thinking blocks that have no text, can break later requests to a model with preserved thinking such as Claude Mythos 5.1. The Claude API runs a prefix check on requests that return thinking blocks, and omitting empty-text blocks is a known cause of failing it. Sending every assistant turn back just as it arrived avoids the problem. That practice is the first of the three habits of an append-only integration.